An outdated Claude Code install is upgraded with one command:

```bash
claude update
```

That upgrade, plus an `ant` CLI configured for the workspace where your agent lives, prepares you to compare a Claude Managed Agents (beta) agent with its security guide. The `ant` CLI matters because it is the means by which the agent gets read. Both requirements belong to the `managed-agents-secure` subcommand of the `claude-api` skill that ships with Claude Code.